`tool_use.input` values in turns already sent to the Claude API are compared by the preserved-thinking check, so altering one counts as an edit on models such as Claude Haiku 5.5 and Claude Fable 5.1. Tool-result text and image bytes are compared too. These are examples and not the whole list: apart from the ignored cases, such as `cache_control` markers and key order, every difference counts. After an edit, the later `thinking` blocks are lost (`drop_block`) or the request fails (`error`).